**Field-by-field reference: the two blocks of a Claude memory tool exchange**

The memory tool, available on Claude 4 and later models, stores information in files that your application keeps. Each operation travels as a pair of JSON blocks, independent of any SDK language.

**The request, written by Claude**

```json
{
  "type": "tool_use",
  "id": "toolu_01D5E6F7G8H9I0J1K2L3M4N5",
  "name": "memory",
  "input": {
    "command": "view",
    "path": "/memories/customer_service_guidelines.xml"
  }
}
```

- `type` is `"tool_use"`, marking a tool call.
- `id` identifies this particular call.
- `name` is `"memory"`.
- `input` is an object. In the `view` call above, it holds `command` and `path`.

**The reply, written by your application**

- `type` is `"tool_result"`.
- `tool_use_id` repeats the `id` of the call being answered.
- `content`, in Anthropic's example exchange, is one text string carrying either a directory listing or a file's contents.

**What `content` holds in that example**

When `path` names a file, a header line comes first. Each line of the file follows, prefixed by a line number padded with spaces and then a tab:

```text
"Here's the content of /memories/customer_service_guidelines.xml with line numbers:\n     1\t<guidelines>\n     2\t<addressing_customers>\n..."
```

When `path` is `/memories`, the header describes the listing's scope, which is up to 2 levels deep with hidden items and node_modules left out. The first entry is the directory itself, the files come after it, and a size precedes every path:

```text
"Here're the files and directories up to 2 levels deep in /memories, excluding hidden items and node_modules:\n4.0K\t/memories\n1.5K\t/memories/customer_service_guidelines.xml\n2.0K\t/memories/refund_policies.xml"
```

Both strings answer the same command, `view`; the requested path determines which shape the example returns.